**I've written plenty of project `.mcp.json` files for Claude Code. Is there a new schema to learn for the admin-deployed `managed-mcp.json`?**

There's nothing new to learn, because `managed-mcp.json` uses the same format as a project `.mcp.json` file. A top-level `mcpServers` object holds one named entry per MCP (Model Context Protocol) server. This example defines an `http` server by its `url`, and a `stdio` server by its `command`, `args` and `env`:

```json
{
  "mcpServers": {
    "github": {
      "type": "http",
      "url": "https://api.githubcopilot.com/mcp/"
    },
    "company-internal": {
      "type": "stdio",
      "command": "/usr/local/bin/company-mcp-server",
      "args": ["--config", "/etc/company/mcp-config.json"],
      "env": {
        "COMPANY_API_URL": "https://internal.example.com"
      }
    }
  }
}
```

Any user on the machine can read this file, so don't store API keys or other credentials in `env` blocks.